Before a quarterly supplier review, a procurement lead has a mixed list of chores. She must find the existing vendor agreements, compare what they say, summarise them for her director, and draw up a new agreement on wording the company has already signed off.

Juro's MCP server, which connects Juro's contract repository with Claude, covers each of these jobs. According to the Juro contracts listing in the Claude marketplace, users can search and analyse contracts, build reports, create contracts from approved templates, and edit and download documents, "all without leaving Claude."

Her list maps onto those functions in order. Search finds the vendor agreements, analysis handles the comparison, and a report serves the director. The new agreement starts from an approved template, and she can then edit the document and download it.